Zero consultations were recorded when Claude Sonnet 5.5 and Claude Haiku 5.5, each at default effort, answered the GPQA Diamond questions with Claude Opus 5.5 available to advise them. Scores barely moved from each model's solo result: up 1.0 points for Claude Sonnet 5.5 and 0.5 for Claude Haiku 5.5, no more than run-to-run noise. In these Anthropic runs the Claude Platform advisor tool had been added with no prompt requesting consultations, and it sat unused.